# Decision guide: should a research agent on the Claude Platform use an orchestrator?

An orchestrator is a model that delegates parts of a task to a worker model. Anthropic measured this shape against Claude Fable 5 working alone on browsing and search benchmarks. The results point to three cases.

**The work is routine, but some runs become very expensive.** Delegation is worth testing. On 10 BrowseComp browsing problems that the model solved reliably, a Claude Fable 5 orchestrator with one Claude Sonnet 5 worker averaged $6.45 USD per run, against $11.99 USD for Claude Fable 5 alone. That is about half, with a measurement band of about 20% on the delegated figures. The expensive runs shrank as well: the 90th percentile was $12 USD with delegation and $33 USD without it. The costliest delegated run came to $42 USD, while the costliest solo run came to $84 USD and also returned a wrong answer.

**The work is hard.** A single model was the cheaper choice in this case. Across the full, harder BrowseComp set, Claude Fable 5 alone reached the accuracy of the orchestrator configuration measured there at 22% to 30% lower cost.

**Lower effort has not been tried yet.** Test that before adding a second model. Effort is the setting that trades cost for intelligence within one model. DeepWideSearch has 220 questions that combine many-row collection with multi-hop retrieval. On it, Claude Fable 5 at `low` effort matched an orchestrator with a Claude Sonnet 5 worker and cost 29% less. It also finished in 4.5 minutes per problem, compared with 7.9 minutes at its default effort.

A practical order follows from these cases: measure the single model at `low`, look at how its per-run costs are distributed, and trial an orchestrator when reliably solved tasks show a long cost tail.